cloudflared is Cloudflare's open-source tunnel connector, and it is one of the two containers you run for MCP tunnels on Claude Platform (research preview). It initiates the outbound-only connections from your network to the tunnel edge, the Cloudflare servers at the far end of that connection. It then carries encrypted traffic between the edge and the proxy, Anthropic's routing component, handing requests to the proxy on `localhost:8080`. cloudflared is not related to a Managed Agent.